# How Anthropic's SDKs and the `ant` CLI carry an API key from API version 2026-10-21

The Claude API accepts an API key in either of two HTTP headers, `X-Api-Key` or `Authorization`. The SDK and `ant` CLI releases that use API version `2026-10-21` switch from the first to the second:

```text
# Before
X-Api-Key: <key>

# After
Authorization: Bearer <key>
```

The switch covers a key in the `ANTHROPIC_API_KEY` environment variable and a key passed in code. The option is `api_key` in Python and Ruby, `apiKey` in TypeScript, Java and PHP, `ApiKey` in C#, and `option.WithAPIKey` in Go. Java's `anthropic.apiKey` system property is covered too. `Authorization` is not new to the SDKs: the auth token option, spelled `auth_token`, `authToken` or `AuthToken` depending on the language, already uses that header.

In `ant` 2.0.0 the rule applies to `ANTHROPIC_API_KEY` and to a key piped to `--api-key-stdin`. The request log printed with `--debug` now has `Authorization: Bearer <REDACTED>` in the place of `X-Api-Key: <REDACTED>`.

Because the API takes both headers, the upgrade work lies in whatever looks at the request on its way out. A proxy or gateway that reads or sets `X-Api-Key` should be changed to use `Authorization`; in an SDK, the alternative is to send the key in `X-Api-Key` yourself. For the CLI, check any proxy that `--base-url` or `ANTHROPIC_BASE_URL` points to, and have it read the key from `Authorization`. Your own program needs the same search, since middleware, log filters and test stubs that read `X-Api-Key` all have to be updated.